**Questions and answers: consent documents and identifiable data in the clinical-trial-protocol skill**

The answers reflect the guidance of clinical-trial-protocol, a protocol-drafting skill in Anthropic's anthropics/healthcare repository.

*Which consent documents does a trial use?*
Section 10.1 lists an informed consent form (ICF) for adults and assent for minors under 18 years. Consents for future specimen/data use and for genetic research are optional.

*Which rules govern consent?*
The compliance references are 21 CFR Part 50, ICH-GCP E6(R2), institutional review board (IRB) requirements and, in US studies, HIPAA Authorization.

*What does the HIPAA Authorization permit?*
In a US study, participants sign it to allow Protected Health Information (PHI) to be used for research and disclosed to the sponsor, to regulatory authorities and for safety reporting.

*What must the authorization state?*
It names the types of PHI, who may use or disclose it, the purpose, the right to revoke, and either the expiration or a statement that no expiration exists.

*Do identifiers enter the study database?*
No. Each participant has a unique subject identification number, such as "001-001". Names, addresses, dates of birth and medical record numbers stay out, and only age is recorded.

*How is a number traced to a person?*
A site master log links the two and is kept separately in a locked location.

*Where are records stored?*
Electronic data sit on password-protected, encrypted servers, and physical records are kept in locked filing cabinets.

*Does the sponsor receive PHI?*
Routine transmissions are encrypted and carry none. Identifiable data, for example for serious adverse event (SAE) reporting, are sent by secure methods.